A Java service continues a paused Claude turn, passes a new value to `.maxTokens()`, and then sees an additional prompt cache write. That outcome is possible on Claude Models on Google Cloud (Google managed), where a change to `max_tokens` can cause another write, as can the order of the JSON fields in the request. PHP code sets the same parameter as `maxTokens`, while C# and Go use `MaxTokens`. This is a platform difference in how the Resumable Messages beta counts usage.